# Which URLs `web_fetch` will open in Claude Managed Agents

Claude Managed Agents (beta, header `managed-agents-2026-04-01`) includes `web_fetch`, a built-in tool that returns pages from the web. The tool opens a URL only if that URL has already appeared in the session, and only some places of appearance count.

Five sources are accepted:

1. The text of a user message, including end-user text that your application relays.
2. The description of a `user.define_outcome` event.
3. The address of a web search result.
4. The text of a page that `web_fetch` returned earlier, provided the page is not a PDF and the full URL is shown.
5. The text of a custom tool's result, when the tool was called directly and the result is not marked `is_error: true`.

Six sources are not accepted: the system prompt, the agent's configuration (an `allowed_domains` entry included), Claude's own output, output from `bash` and the other sandbox tools, an MCP tool result, and a file attached to a user message. When an agent needs a URL that the session has not yet seen, put it in a user message.

The scheme prefix is optional, so `example.com/docs` can count without `https://`. A link that displays words in place of its address, such as "Contact support," cannot always be opened.

The rule exists because a URL can carry data to the site it names. Requiring a prior appearance lowers the chance that injected text assembles a URL holding private data. It does not remove that chance: end-user text, search results, fetched pages and custom tool results can all bring new URLs into a session. For that reason `allowed_domains`, the tool's list of permitted sites, should remain set. The Messages API has a similar URL validation rule, but its list of sources is different.